**Q: Micro1 and Claude. What were the results?**

Micro1 is a talent sourcing platform that used Claude for technical hiring. In its article "Building AI agents for startups," published November 3, 2025, Anthropic said Micro1 conducted 3,000+ AI-powered interviews daily with Claude and reduced recruitment costs by 85% compared with traditional methods. It also reported an effect further down the hiring funnel: when candidates screened by AI reached human interviews, pass rates were 5x higher. Anthropic grouped Micro1 with Legal Soft and Inscribe as examples of agents scaling operations.